A volunteer maintains the website of a community choir that rehearses online. Some singers enter an email address before joining and others leave the box empty. He wants one piece of joining code that handles both groups.

The site uses Zoom Meeting SDK Web Client View, where `ZoomMtg.join()` takes an object of options. The zoom-meeting-sdk-web-client-view skill in the partner-built Zoom plugin warns against passing optional keys such as `userEmail`, `tk` and `zak` with `undefined` values. It ties unsanitized optional fields to a partial join with a black screen. The recommended approach is to build a payload and attach those keys only when they are non-empty strings:

```javascript
const joinPayload = {
  signature: signature,
  meetingNumber: meetingNumber,
  userName: userName,
  passWord: passWord
};

if (typeof userEmail === 'string' && userEmail !== '') {
  joinPayload.userEmail = userEmail;
}

ZoomMtg.join(joinPayload);
```

He applies the same check to `tk` and `zak`, so an empty value leaves the key out entirely.